**A connection still open 90 seconds into a pause**

Traffic at the 90-second mark doesn't mean that a pause failed on a self-hosted Claude Managed Agents server. By then, Git transfers through the server are over, since they end within about 10 seconds, and the 1-minute window for sending credentials has closed. Connections, however, can be kept for 2 minutes. Stop the sandbox if that is too long. The component behind both the credential window and the connection window is the egress gateway.